An interactive fiction game wants brief lines for dialogue and long passages at chapter endings, and it streams only the long ones. Its developer had been restarting the stored conversation whenever the length limit changed, assuming that every setting was locked.

The restart is unnecessary. With message threads, the beta Claude Messages API feature that keeps a conversation on the server for a short time (header `message-threads-2026-08-12`), `max_tokens`, `stop_sequences`, `stream`, `metadata` and `service_tier` can change on each turn. The game can send a small `max_tokens` on one continue request, then a large one with `stream` turned on for the next.

The same freedom covers other fields that are neither create-only (`system`, `tools`) nor fixed (such as `model`, `thinking` and `tool_choice`, which must match on every request). `fallbacks` is a special case with rules of its own.